# Decision guide: privilege before opening an investigation with the employment-legal plugin

The internal-investigation skill in the employment-legal plugin (part of Anthropic's claude-for-legal repository) puts a privilege check ahead of any file creation. Mode 1, which opens a new matter, starts on `/employment-legal:investigation-open`, "open an investigation" or "start an investigation into". Its intake questions come in one block and cover the allegation in plain terms, the complainant or trigger (complaint, tip, audit, manager observation), the respondent or subject, the approximate timeframe, the investigation type, representation and employer status, and whether the matter is attorney-directed.

**The investigation is attorney-directed.** The intake notes that work product protection applies in this case.

**HR is running it, with legal only advising.** The privilege analysis changes materially, and the skill's default labeling may be misleading. Claude is told to flag the question to the attorney before creating any log or file.

**Counsel did not initiate it for the purpose of obtaining legal advice.** The same warning and the same instruction apply: raise it with the attorney first.

**There is any doubt at all.** The attorney should settle whether privilege applies before investigation files exist. The skill's reason is that improperly labeled materials can create problems in discovery if privilege is later challenged.

Behind these branches is the skill's statement that "Marking does not create privilege." The work-product header on each file shows the protection that is intended, and including it is important. Whether an output is actually privileged turns on three things: attorney direction of the investigation, the purpose for which documents are created, and how they are afterwards used or disclosed.